A genealogy research tool has two screens built on one Python backend. The public screen prints only Claude's answer. The archivist screen should also show a summary of the reasoning, in gray. Which loop belongs to which screen?

The stream object returned by `client.messages.stream(...)` in the Claude Python SDK can be read two ways. For the answer alone, `text_stream` yields the response text:

```python
for text in stream.text_stream:
    print(text, end="", flush=True)
```

Iterating over the stream itself yields events, so reasoning and answer can be styled separately:

```python
for event in stream:
    if event.type == "content_block_delta":
        delta = event.delta
        match delta.type:
            case "thinking_delta":
                print(delta.thinking, end="", flush=True)
            case "text_delta":
                print(delta.text, end="", flush=True)
```

The reasoning text is in `delta.thinking` and the answer is in `delta.text`. The archivist request also needs `thinking={"type": "adaptive", "display": "summarized"}`, because many models omit the summary by default.